**Is it safe to wrap a third-party MCP server?**

*I found a handy MCP server written by someone I don't know. It only returns text, so I figure wrapping all its tools as custom tools on my self-hosted Managed Agents worker is harmless.*

Text is where the risk lies. In Claude Managed Agents (beta), a wrapped tool's name, description and results all go into the model's context, just as for any other tool. Treat them as untrusted input: they can sway how the agent uses its remaining tools, and that includes `bash` running on your worker host.

Limit wrapping to MCP servers that you operate or trust. Even with such a server, declare only the tools you actually want the agent to call instead of everything the server lists.